The built-in browser and Claude in Chrome are the two ways Claude Cowork can use the web. With the built-in browser, Claude works in its own browser in the Claude Desktop side panel. There is nothing to install, and it doesn't touch the user's tabs or logins, which suits handing off the web part of a task and continuing to work. Claude in Chrome is an extension through which Claude works in the user's own Chrome browser, on the current page, with the accounts already signed in. It suits work on a page in front of the user.